**Comparison: "metadata_only" and "content" in Anthropic telemetry destinations**

Each telemetry destination returned by the `anthropic_telemetry_destinations` data source of the Anthropic Terraform provider has a read-only String, `items.traces.content_mode`, that says what the spans exported to that destination contain. Only two values are available, "metadata_only" and "content". They differ in how they interact with a neighboring attribute, the Number `items.traces.max_content_bytes`.

That attribute caps the bytes of content in a single exported span. For the purposes of the cap, four things count as content: model prompts, model responses, tool inputs and tool outputs. Longer content is shortened by the API to the stated size before the span is delivered. A `null` value does not mean that content is unlimited; it means that the API's own maximum is the only limit.

| Question | `metadata_only` | `content` |
|---|---|---|
| Can the destination hold a `max_content_bytes` value? | Yes, it keeps the value | Yes |
| Is that value in effect? | Not yet | Yes |

A number in `max_content_bytes` therefore has to be read alongside the mode. On a `metadata_only` destination it is a retained setting, and it starts to apply once `content_mode` is `content`. On a `content` destination it is the per-span limit that the API enforces.

This configuration prints both values for every destination:

```hcl
data "anthropic_telemetry_destinations" "all" {}

output "content_limits" {
  value = {
    for d in data.anthropic_telemetry_destinations.all.items :
    d.id => {
      mode  = d.traces.content_mode
      limit = d.traces.max_content_bytes
    }
  }
}
```